For production, use Redis or a database: that warning appears as a code comment in the Zoom plugin's meeting dashboard example, part of the use case "Meeting Details with Event Subscription" in `anthropics/knowledge-work-plugins`. It concerns how the example keeps the Zoom meetings it tracks. Records are written with `set` and read with `get` on an in-memory JavaScript `Map` named `meetings`.

```javascript
// In-memory store (use Redis/database in production)
const meetings = new Map();

meetings.set(meetingId, meeting);
meetings.get(meetingId);
```